Revenue received in advance is deferred by crediting deferred revenue and debiting cash or accounts receivable. To recognize revenue that was deferred earlier, the entry credits revenue and debits deferred revenue. Where recognition comes with a new receivable instead, revenue is credited and accounts receivable is debited. These three patterns are the typical revenue recognition entries listed in `journal-entry-prep`, a skill in Anthropic's Finance & Accounting plugin.